# Reference Card: The Seven AI/ML Dimensions in saas-msa-review

**Where it lives:** the saas-msa-review skill, commercial-legal plugin, Anthropic's claude-for-legal repository.

**Why it exists:** the skill ranks AI/ML data rights as the #1 emerging negotiation point in SaaS contracts and holds that the issue is more than a one-line check for a training clause.

**The sequence Claude is told to follow:**
1. Explicit grant
2. Implicit grant via policy
3. Anonymization standard
4. Competitive contamination
5. Opt-out scope and durability
6. Output ownership
7. Downstream regulatory chain

**Step 6 in detail.** When the SaaS product generates AI output, such as drafting, summarization or analysis, the reviewer asks who owns that output and whether the vendor may use it as training examples. Third-party AI subprocessors are checked here too. A vendor may pass customer data to an outside LLM from OpenAI, Anthropic or Google, and the subprocessor list and data flow reveal it.

**Step 7 in detail.** The focus turns to the customer's own regulatory exposure from the vendor's AI use of its data. The skill names EU AI Act deployer obligations, FTC §5 exposure for undisclosed data sharing (citing *FTC v. Humor Rainbow/OkCupid*), and state AI laws.

**What each answer is measured against.** The practice profile, which holds the team's own positions, should address every dimension under the heading `## AI/ML training rights`.

**When the contract says nothing on any of the seven.** Silence is still reported, in these words: "The agreement is silent on AI/ML training rights — request an explicit prohibition or a defined carve-out tied to each of the seven dimensions above."